A confidential OAuth client's secret does not end up in the MCP Inspector's catalog file, because the Inspector holds it in the separate secret store. The per-server setting for it is `oauth.clientSecret`. Identifying a static client is done with `oauth.clientId`. Scopes to request are supplied as a single string, not a list of strings, in the same entry's `oauth.scopes` field.